EFS coverage on Claude models on Google Cloud (Google managed) has boundaries that a platform should check while planning. Enterprise Frontier Safeguards (EFS), currently in beta, doesn't cover batch prediction, and the other EFS limits apply in addition to that one. For the question of which models are included, Google maintains the list of models that EFS covers at https://docs.cloud.google.com/gemini/platform/models/partner-models/claude/enterprise-frontier-safeguards.